Kwame built a command-line chat tool for brainstorming podcast episodes with Claude. He added a step that refreshes a conversation summary after replies, but the prompt now hangs until the summary call returns. He also wants quitting to be immediate, even with a summary in progress.

The `InstantCompactingChatSession` class in the Claude Cookbook recipe "Session memory compaction" (Python 3.11 or higher, Anthropic SDK, `claude-sonnet-4-6`) addresses both points. It runs updates to the session memory, its summary of the conversation, in a `threading.Thread`, so the chat is not blocked. Those threads are daemon threads, so background work doesn't prevent the program from exiting. The constructor keeps a slot for the update thread:

```python
import threading

# inside __init__
self._update_thread: threading.Thread | None = None
```

Kwame can move his summary call into such a thread and return to the prompt right away.